**Q: In a Zoom Video SDK Android app, event listeners should be registered before joining the session, correct?**

Correct. The Video SDK Android preflight runbook in the partner-built Zoom plugin (`anthropics/knowledge-work-plugins`) places listener registration in the first step, together with initialization, ahead of both the token and the join. Its full lifecycle order is:

1. Initialize the SDK client/context and register event listeners.
2. Generate or fetch the session token from the backend.
3. Join the session and establish media streams.
4. Handle participant, media and control events during the active session.

The same runbook names a listener binding or order issue as one possible cause of stuck media state, the other being a permission or device problem.